Crisis helplines, Koko (the provider of the safety plan tool), and Anthropic are separate organizations with different roles. Helpline responders are not Anthropic employees, and Koko is not part of Anthropic, so neither can address questions about Claude, an account, technical issues, or billing. For those matters, visit support.claude.com, check account settings for help options, or use the thumbs down button on any Claude response to flag a concern.